With a free afternoon and a growing Claude API bill, the author of a screenplay-feedback tool starts shortening tool descriptions, because that edit is the easiest one in sight. She has profiled where the tokens go but hasn't asked which change is worth the most.

Sizing comes before touching code. Each lever that the profile makes applicable, such as caching the stable prefix, batching work nobody is waiting on, or trimming input, first receives a savings ceiling: the most it could save. Those ceilings order the shortlist. The report must also keep estimates visibly different from measurements. A ceiling drawn from the usage and cost reports appears as a dollar range labeled `measured`. One drawn from app-side `usage` logs or a reported bill total appears as a percentage of the bill, and one drawn from reading code appears as "largest / medium / small" or an order-of-magnitude band.